**Files API types in the Anthropic C# SDK**

The treasurer of a community sports league wants the season's fee spreadsheet, which Claude builds with an Agent Skill, saved onto the club's shared drive. The volunteer writing the C# tool knows that file operations go through the client, but he has been guessing at namespaces for the related types and tried the messages one first.

The Files API has its own namespace in the Anthropic C# SDK. Code that works with `client.Files` imports it like this:

```csharp
using Anthropic.Models.Files;
```

For Agent Skills output, the download goes through `client.Files.Download(fileId)`, followed by `ReadAsStream()` on the response. The volunteer's tool can copy that stream to the drive.

`Anthropic.Models.Messages` remains the home of non-beta message request and response types, while Files API types come from `Anthropic.Models.Files`.